**Telling apart failures when setting a Plugin's served version**

An HTTP status alone does not identify why a Claude Enterprise Plugins API request to change a served version failed, since several codes share a status. A 400 may carry `cmek_key_disabled`, `cmek_key_network_blocked` or `scan_failed`. A 409 may carry `scan_pending` or `skill_name_taken`, and a 403 may carry `sandbox_egress_restricted`. Client code finds the value in `error.details.error_code` of the Update Plugin response (`POST /v1/organizations/plugins/{plugin_id}`) and should also expect the general HTTP errors.